**Some Claude Code requests hitting my gateway have `"fallback_check":1` inside `metadata.user_id`. It looks odd. Can I block them?**

Don't reject them. Claude Code puts `"fallback_check":1` into the JSON string in `metadata.user_id` on some of its own classifier requests. It does this when auto mode's server-side checks don't reach a session.

Each of these requests is checking an action in an auto mode session. After some rejections, Claude Code denies the action that the request was checking, so a rule in your LLM gateway that blocks requests carrying the key can stop developers' actions from running. Let requests with this key through.